**Q: If my `installed_plugins.json` gets corrupted and Claude Code rebuilds it, the old contents are gone for good, right?**

Not since Claude Code 2.1.283 (September 25, 2026). That release improved recovery for the case where `installed_plugins.json` cannot be read at all. Before rebuilding the file, Claude Code kept the unreadable contents in a separate file beside it, so the original data remained available to inspect.

You do not have to hunt for the saved copy. Run the plugin listing command, which that release changed to name the file holding the preserved contents:

```
claude plugin list
```